No packaging, no signing, no API key and no separate login are required to make a desktop app from a Claude artifact, with the last two unnecessary because the app runs on the user's Claude account. The process begins with a description of the app given to Claude, continues with a trial run as an artifact, and ends with a click on "Install as app," the beta feature in Claude for Mac and Windows.